**Q: In a LangChain XML agent on Claude, what makes generation halt after a tool call, and what reads the XML afterwards?**

Those jobs belong to the last two stages of the agent chain in the Claude Cookbook's Python tutorial "Claude RAG agents with LangChain v1" (March 14, 2024, langchain 0.1.11):

```python
from langchain.agents.output_parsers import XMLAgentOutputParser

llm.bind(stop=["</tool_input>", "</final_answer>"]) | XMLAgentOutputParser()
```

Here `llm` is the tutorial's `ChatAnthropic` object for `claude-opus-5-5`. The `llm.bind(stop=[...])` call tells the LLM when to stop generating, and it lists two strings: `</tool_input>`, the tag that closes a tool's input, and `</final_answer>`, the tag that closes the final reply. `XMLAgentOutputParser`, imported from `langchain.agents.output_parsers`, then parses the agent's output.